A startup banner in a resume review service prints the Claude models that it can use. The developer made one list call and started sketching a loop to ask for "the next chunk" until nothing is left.

That loop already exists in the Anthropic Rust SDK (beta). A list method returns one page at a time, so a plain call yields a single page of results. Adding `auto_pager()` changes this to item-by-item reading:

```rust
let mut models = client.models().list(ModelListParams::new()).auto_pager();
while let Some(model) = models.try_next().await? {
    println!("{}", model.id);
}
```

Every `try_next().await?` hands over the next item, here one model. When more pages are needed, the SDK fetches them itself. The resume service can drop its paging sketch and print the ID of every model from this one loop.